Marisol runs a small food pantry and needs new grant money before next year's budget is set. She already drafts her appeals and board reports with Claude, and she wonders whether she can look for foundations that back hunger relief in the same place, without switching to a separate research process.

Kindora Funder Discovery is a plugin listed on the Claude marketplace for that purpose. Its tagline is "Find funders who support causes like yours," and it is aimed at nonprofit leaders. The listing describes the goal as making funder research "a native part of your AI workflow," meaning the search for funders happens directly from Claude. To start, Marisol opens the plugin's page at claude.com/marketplace/plugins/kindora-funder-discovery and selects the "Add to Claude" button, which opens in a new tab.